**I enlarged the Claude button, but the border is still thin. Bug?**

That's the intended design. On the Claude Platform OAuth (beta) buttons, for sign-in and for Linked billing, two things hold their size when you change `font-size`: the 1-pixel border and the focus outline. All the other dimensions follow the button's font size, including height, padding, corner radius, the logo, and the gap between logo and words.

The CSS shows the difference in its units:

```css
border: 1px solid var(--claude-button-border);
border-radius: calc(8em / 14);
```

The border is written in `px`, as are the focus outline's values, while the corner radius uses `em` and so grows or shrinks with the text. Leave the border at 1 pixel on a larger button.